Dana keeps a spreadsheet of which tools Claude can use in each Slack channel at her logistics firm, and it is always out of date. Today someone asks why Claude in `#dispatch` has a repository nobody remembers adding.

Claude Tag already keeps this record. At `claude.ai/admin-settings/claude-tag`, Dana opens the channel's page from the **Channels** tab and reads the **Claude's access** table. It lists every connector, plugin, skill and repository that reaches that place, including items inherited from the workspace or from the **Slack** page, which covers every connected workspace and channel.

A bundle (a grouped set of access from the **Bundles** tab) that reaches the place has its own row, with the items it brings listed beneath it. The **Inheritance** column says where each bundle, and each item outside a bundle, comes from, which answers the repository question.